**Q: While Claude Code's retry watchdog waits out a usage limit, will it notice if the limit gets lifted early? I set the recheck variable to 30000 and nothing seemed to happen.**

It can notice, but 30000 is out of range. `CLAUDE_CODE_RETRY_WATCHDOG_USAGE_LIMIT_RECHECK_MS` accepts plain digits from `60000` to `10800000`, and when it is unset or outside that range, Claude Code makes no checks. The value is the minimum interval in milliseconds between checks of whether the usage limit was already lifted, while a request waits for the reset with `CLAUDE_CODE_RETRY_WATCHDOG` set. When a check finds the limit lifted, the request goes out at once.

```bash
export CLAUDE_CODE_RETRY_WATCHDOG=1
export CLAUDE_CODE_RETRY_WATCHDOG_USAGE_LIMIT_RECHECK_MS=60000
```

It requires Claude Code v2.1.305 or later, and there are cases where Claude Code skips these checks.